A product manager at a recruiting company wants the interview room in her web app to stay simple: camera, microphone and a text chat. She asks her developer whether choosing which parts of the ready-made Zoom interface appear means rewriting it.

It is a matter of configuration. In the Zoom Video SDK UI Toolkit, the pre-built interface is made of feature components, and each is toggled on or off through the `featuresOptions` object. That object sits inside the config passed to `uitoolkit.joinSession`, the call that starts a session:

```javascript
const config = {
  videoSDKJWT: "your-jwt-token",
  sessionName: "SessionA",
  userName: "UserA",
  sessionPasscode: "abc123",
  featuresOptions: {
    video: true,
    audio: true,
    chat: true,
  },
};
```

Each key names a component. Here `video: true` turns on the video layout, `audio: true` the audio button and controls, and `chat: true` the in-session chat, as the Zoom plugin's reference in Anthropic's knowledge-work-plugins repository describes.